Greta's nightly jobs call Claude Code from shell scripts, with nobody at the keyboard and no SDK code involved. A teammate's TypeScript agent has a setting that keeps the system prompt the same across machines for cache reuse, and she wants the same effect from the command line.

The teammate's setting is the Claude Agent SDK option `excludeDynamicSections`, which moves per-user context such as the auto memory location out of the system prompt and into the first user message. In non-interactive CLI mode, the equivalent is the Claude Code flag `--exclude-dynamic-system-prompt-sections`:

```bash
claude -p "Triage the open issues in this repo" --exclude-dynamic-system-prompt-sections
```

Greta should weigh the tradeoff described for the SDK option. Moved text still reaches Claude, but instructions carry marginally less weight in a user message, so Claude may follow its auto memory guidance less consistently.